**Why a new Claude dream shows no outputs and zero tokens**

Right after a developer creates a dream with the Claude Dreams API (beta), the dream object lists no output memory store and reports zero for all of its token counts. Nothing has gone wrong in that case. The job, which reorganizes a memory store using past sessions, has not yet begun, so neither the memory store nor the session transcripts have been read. An empty `outputs` array and all-zero `usage` counts are what the API returns while the dream's `status` is `pending`.